An operations director wants one sentence by noon naming the reason a run of welded brackets failed, so that she can assign the fix and close the matter.

The root-cause-capa skill in Anthropic's Claude for Manufacturing plugin will not give her that sentence. Its second governing rule is "Rank, do not conclude." The output is a set of candidate causal chains with supporting and contradicting evidence, and the skill never produces a single unqualified verdict.

The skill holds that a confident wrong root cause is worse than a ranked list, because it closes the investigation and the fix fails. The director therefore receives candidates ordered by evidential strength. Each one shows what supports it and what contradicts it, and names the test that would confirm or kill it.